An uncaught tool exception costs more than one call in an async tools loop on the Claude Messages API, where slow calls are answered as running and finished later. If the loop exits there, Claude's current response is lost, and so are the final results already gathered from earlier calls. Catch the error and report it to Claude. Treat a missing input or an unrecognized tool name the same way. Each case becomes a `tool_result` with `"status": "failed"`, as in these Python examples:

```python
{"type": "tool_result", "tool_use_id": tool_use_id, "content": "Missing input: package", "status": "failed"}
{"type": "tool_result", "tool_use_id": tool_use_id, "content": f"Unknown tool: {name}", "status": "failed"}
```